After moving his photography business to a new web address, Rafael finds that his signup popup is still tied to the old domain. An outdated holiday form also needs to go, and he is curious whether he can build a fresh popup from Claude.

The Poptin plugin for Claude includes `manage-poptin-popups`, a skill that inspects and manages existing Poptin popups and embedded forms. Its listed actions are rename, pause, resume, domain changes and deletion. Rafael can inspect his popup, change its domain to the new address, and then either pause the holiday form or delete it.

His question about building something new goes to the same skill, which is also used to explain current limits on popup creation and design. The actions it lists apply to popups and forms that already exist.